**Replies to replies on a discussion board**

For a knitting forum's weekly digest, Claude summarizes threads, and the developer's first design describes a comment as something that contains more comments. That self-reference makes the schema recursive, and structured outputs in the Claude API, which hold Claude's response to a JSON schema, don't support recursive schemas.

Reuse itself is allowed. `$ref` and `$defs` are supported, along with `anyOf` and `allOf` for combining schemas and `enum` and `const` for fixing values. A flat list in which each comment names its parent avoids the loop:

```json
{
  "type": "object",
  "properties": {
    "comments": {"type": "array", "items": {"$ref": "#/$defs/comment"}}
  },
  "required": ["comments"],
  "additionalProperties": false,
  "$defs": {
    "comment": {
      "type": "object",
      "properties": {
        "id": {"type": "integer"},
        "parent_id": {"type": ["integer", "null"]},
        "tone": {"type": "string", "enum": ["question", "tip", "praise"]}
      },
      "required": ["id", "parent_id", "tone"],
      "additionalProperties": false
    }
  }
}
```

The forum's code rebuilds the tree from `parent_id`.